**Q: I'm an Admin in our Claude org. Why can't I find the plugin settings?**

The role labeled **Admin** in your members list doesn't include them, despite its name. On Claude Team and Enterprise plans, the people who manage the organization's plugins in **Organization settings** are Owners and Primary Owners. To get a plugin added or its availability changed for claude.ai and Cowork, ask one of them.

Enterprise has one more route. A member whose custom role includes viewing or managing the organization's libraries can open the plugin settings too. That permission is the **Libraries** row in the roles editor at **Organization settings > Roles**.